**Billing and retries in Resumable Messages**

Resumable Messages (beta) lets one Claude API turn span several requests, and the API bills each request that it serves. Retries count among the billed requests. For that reason, an application should set a budget for the turn. A retry has a second effect beyond cost: when a resuming request fails and is retried, server tools can run again.